Before a script can build a Word file out of classes like `Document`, `Paragraph`, `TextRun`, `Table` or `ImageRun`, it has to load them, along with helpers such as `Packer`, `Header`, `Footer`, `AlignmentType` and `HeadingLevel`. All of them come from one call:

```javascript
const { Document, Packer, Paragraph, TextRun } = require('docx');
```

A global installation of the `docx` library is taken for granted, and `npm install -g docx` supplies it when it is absent. This setup comes from docx-js.md, the tutorial in the docx skill of the Resume Generator demo in Anthropic's claude-agent-sdk-demos repository.